**Q: I came across Coefficient SuperAgent in the Claude marketplace. What is it actually for?**

Coefficient SuperAgent is an agent for asking questions about a company's business data. Its Claude marketplace listing calls it "the data agent built for everyone," and the subjects it names as examples are pipeline, revenue and customers. The answers come from the systems the company already uses. Those include tools such as Salesforce, NetSuite or Snowflake, provided an admin has approved them. In practice, someone asks a business question in Claude, and SuperAgent returns the results there as charts, dashboards and data tables.